"What is actually drawing these shapes?" asks a front-end developer browsing Claude plugins. She has seen a listing for a 3D viewer and wants to know what technology sits underneath it before she tries it out.

The answer is in the plugin's name. Three.js 3D Viewer, listed in the Claude marketplace, is powered by Three.js, which the listing describes as "a popular JavaScript library for rendering 3D graphics in the browser." Rendering here means turning a description of a 3D scene into an image on screen, and Three.js does that work in JavaScript within a web browser.

The plugin is a demo interactive viewer that uses this library to generate and display 3D scenes, models, and animations directly in the conversation. She can find it at claude.com/marketplace/plugins/threejs-3d-viewer and add it with the "Add to Claude" link.